Most small and medium businesses skip the moment to address a mismatch with a new hire and regret it at month six, according to the onboarding reference of hiring-screener in Anthropic's Small Business plugin. That moment comes 30 days in, when the person can be measured against the very rubric criteria used to hire them, this time with evidence from real work. The skill schedules it as its day-30 checkpoint.